**Q: We just published Server Cards for our MCP servers. How can I test that they're served properly without starting a session with each server? All I have handy is our domain.**

Run `server-card/check` in the MCP Inspector CLI. It runs the hosting checks and prints a per-check report without connecting to the server:

```bash
mcp-inspector --cli --method server-card/check example.com --format json
```

The target can be a card URL, an AI Catalog URL (any URL ending in `/.well-known/ai-catalog.json`), or a bare domain. For a bare domain, the CLI looks up the catalog at `https://<domain>/.well-known/ai-catalog.json`. One limit matters for large catalogs: the first 20 cards listed are checked in turn, and any beyond them are reported as skipped. Check those by passing their card URLs directly.